**On-call runbook: the code exchange returns `unauthorized_client`**

*Applies to:* apps that use linked billing, part of the Claude Platform OAuth beta.

*Symptom:* A customer approved your app, but exchanging the authorization code fails with `unauthorized_client`. No connection (the record that ties the customer's Claude organization to one of your user profiles) has been made.

*Time available:* The code lasts 5 minutes, and this refusal doesn't consume it. Keep it.

1. **Read `error_description`.**
   - `the client is not registered for this grant`: the app has no operator service account.
   - Text that names a workspace problem: the default workspace is missing or archived, or the operator service account isn't a member of it.
2. **Open the app's setup in the Claude Console and check all three items.** Choose an operator service account if there is none. Choose a default workspace that isn't archived. Make sure the account is a member of that workspace; if it isn't, pick one that it belongs to, such as the built-in **Default** workspace.
3. **Save, then exchange the same code.**
4. **If it's refused again, pause and retry.** `auth.claude.com` can take a few minutes to see a saved change, so an immediate second refusal doesn't show that the fix was wrong.
5. **If the code expires while you wait,** send the customer to approve again.

*Branches:*

- When the Console reports that the service account no longer exists, follow the procedure for changing the app's service account.
- When the three checks pass, the account exists and refusals continue, contact Anthropic support, or your Anthropic account team if you have one.